For weeks the AI job at a small web agency ran without trouble. On Monday it began failing with an authentication error, although nobody had touched the pipeline file. Sofia, who looks after the agency's GitLab projects, needs to know where to look.

The agency runs Claude Code for GitLab CI/CD, which is in beta and maintained by GitLab, and its provider is the Claude API. For authentication errors with that provider, the check is to confirm that `ANTHROPIC_API_KEY` is valid and unexpired. Sofia finds the variable under **Settings** → **CI/CD** → **Variables**. If the key is no longer valid, she replaces it there as a masked variable, protected if needed, and never commits it to the repository. This check applies only to the Claude API, because Amazon Bedrock and Google Cloud's Agent Platform don't use that variable.